**`session.files_synced`, `session.error`, then the file list**

`session.files_synced`, `session.error` and the session's file list are consulted in that order to download everything an agent wrote on a self-hosted Claude Managed Agents server, where the Files API is in preview. After the agent's turn ends:

1. Wait, with a time limit, for `session.files_synced`.
2. List events of type `session.error`, which report outputs that the server couldn't store.
3. List the files and download them.

All three steps send the betas `managed-agents-2026-04-01` and `self-hosted-files-2026-12-09`.